Two restaurant chains are changing arrangements with a menu-writing platform in the same week. One wants the ordinary service, and the other is switching to a setup where data isn't retained. The developer's checklist says to clear each chain's approval flag.

That checklist is right for only one chain. On Claude Platform, Enterprise Frontier Safeguards (EFS) and zero data retention (ZDR) rely on one shared eligibility mark, which sits on the customer's user profile. Ending EFS begins identically for both chains: their traffic moves off EFS. The paths split after that. For the chain taking ordinary service, the platform removes the mark. For the chain that will be served with ZDR, the platform leaves the mark in place, because the same mark covers ZDR. Deleting a user profile removes the mark too.